**Q: Our staff keep getting asked to reconnect Microsoft 365 in Claude, like clockwork. Is the connector just built to expire that fast?**

No. A connection through Claude's Microsoft 365 connector normally has a 90-day expiry. When members are prompted to reconnect on a regular cycle that is much shorter than that, the usual cause is a sign-in frequency policy in your tenant's Microsoft Entra Conditional Access settings.

To confirm it, an admin can open Sign-in logs in the Microsoft Entra admin center, go to the User sign-ins (non-interactive) tab, filter by an affected member, and open the failed entry. The code `AADSTS70043` points to a sign-in frequency policy, and the entry's Conditional Access tab names the policy.